Latency with server-side fallback depends on whether the first model declines. This beta Claude Messages API feature answers in one round trip by running a refused request again on a fallback model. When the refusal arrives before any output, the time to first byte includes the declined attempt. The app waits through the attempt that was refused as well as the start of the fallback model's answer.